Two campus facilities teams share code for a Claude tool that routes maintenance work orders. One belongs to a private university and the other to a public one. Their developers hope to share a checklist for Anthropic's Enterprise Frontier Safeguards (EFS, in beta) application too, and the standard company list doesn't match either institution.

Part of the checklist is common: both add an accreditation ID, and both can leave out the registration number.

The public university has one more addition, a government web page that names it. It can also skip the finance figure (a publicly available number such as revenue or employee count, with its source) and the majority owner. Those two skips aren't listed for a private university, so that developer still collects them from Finance and Legal.